Creating a new product in a Horoshop (Хорошоп) store, or changing an existing one's name, price, old price, discount, availability or per-warehouse stock, images, stickers or SEO, is catalog editing that can be done from chat. Finding and editing products and categories in this way is the role of manage-catalog, a skill in the Claude marketplace plugin Store Manager for Horoshop by MakeBox.